Her terminal is open in a folder of unrelated coursework when a teaching assistant decides to review the security of her quiz-grading agent. She wants to know what gets read, both on the hosted side and on her disk.

The check for Claude Managed Agents (beta) comes with the `claude-api` skill bundled with Claude Code:

```text
/claude-api managed-agents-secure
```

It fetches the guide "Secure your Managed Agents deployment". Through the `ant` CLI, which must be set up for the agent's workspace, it reads the agent, its recent sessions and scheduled deployments, and the environments and vaults that those use.

Locally, it searches the current folder's files for text that looks like a secret key and lists only the names of matching files. That search happens unless she asks the skill not to do it, which she can do here. The subcommand changes nothing.